**Inspecting and modifying a Claude API request message in C# v13**

To make an altered version of a message with a `with` expression in `Anthropic` 13.0.0 (API version `2026-10-21`), first get the class for its role, because the union's `Role` and `Content` have become read-only. `TryPickUser`, `TryPickAssistant`, `TryPickSystem`, `Switch`, and `Match` all give you that class.

When reading beta messages, allow for a `null` `BetaMessageParam.Content`, as a `BetaSystemMessageParam` may omit its content. Checking only the role requires no unwrapping:

```csharp
if (message.Role.Value() == MessageParamRole.Assistant) { }
```

The role types are `MessageParamRole` and, for beta messages, `BetaMessageParamRole`.